**We have an organization in the Claude Console. Can we use the Connectors API to pull our connector list?**

No. The Connectors API, which includes `GET /v1/organizations/connectors`, is a beta offered only to Claude Enterprise organizations. Claude Platform organizations, the ones managed in the Claude Console, cannot use it.

A second exclusion applies as well: an organization that has HIPAA readiness enabled has no access to the Connectors API either. So the API works for you only if your organization is on Claude Enterprise and HIPAA readiness is not turned on for it.